# Worked example: a monthly budget bar in Claude Desktop on 3P

An organization running Claude Desktop on third-party (3P) on macOS or Linux wants a budget bar in the status line, the single line of text above the message box that comes from the program named in `sessionStatusLine`. Its own scheduled job writes two whole numbers, dollars used and the limit, to `/opt/example/budget.txt`.

```sh
#!/bin/sh
BUDGET_FILE=/opt/example/budget.txt

[ -r "$BUDGET_FILE" ] || exit 0
read -r used limit < "$BUDGET_FILE"
case "$used" in ''|0?*|*[!0-9]*) exit 0 ;; esac
case "$limit" in ''|0*|*[!0-9]*) exit 0 ;; esac

percent=$((used * 100 / limit))
if [ "$percent" -ge 90 ]; then color=31      # red
elif [ "$percent" -ge 70 ]; then color=33    # yellow
else color=32                                # green
fi

full="" empty=""
for step in 10 20 30 40 50 60 70 80 90 100; do
  if [ "$percent" -ge "$step" ]; then full="${full}■"; else empty="${empty}□"; fi
done

printf '\033[%sm%s\033[0m%s \033[%sm%s%%\033[0m of $%s used this month\n' \
  "$color" "$full" "$empty" "$color" "$percent" "$limit"
```

With `410 500` in the file, the percentage is 82. That is at least 70 and below 90, so the color is yellow (33) and the line reads `■■■■■■■■□□ 82% of $500 used this month`. The contents `460 500` give 92% in red (31), and `300 500` give 60% in green (32).

Suppose the job changes `410 500` to `460 500` while the user is reading an answer. The bar stays yellow for now, because no timer drives the status line. The program runs again when a session opens, Claude finishes a turn, a turn's result arrives, the user picks another model, or the app regains focus.

If the job writes `410.50 500`, the file no longer holds two whole numbers and the script prints nothing. The line vanishes without an error message, as it does after an exit code other than 0 or a run of more than 10 seconds, and the next successful run restores it.